**Q: What have customers said about Claude Security? Anything on speed?**

Anthropic's public beta announcement included quotes from organizations that had used Claude Security. One said it "helps us accelerate how we generate and secure new code at the scale and speed of DoorDash," adding that it "surfaces deep vulnerabilities accurately, and pipes findings right into our workflows so engineers can act on them in context." Another customer said its strongest signal is how quickly a finding turns into a PR (pull request) it can actually merge rather than a ticket, and reported: "We've used patches built with Claude Security to close real vulnerabilities in minutes, not days." These are the customers' own accounts of their experience.